**Q: owner-liveness-sweep finding types and severities?**

The `owner-liveness-sweep` action in anthropics/claude-plugins-community checks the owners and repositories behind the plugin marketplace's external github.com entries and sorts its findings into six classes at three severity levels.

- Fails the run: `identity_changed`.
- Reported: `owner_missing`, `repo_moved` and `repo_missing`.
- Info: `unbaselined` and `baseline_orphans`.

The two info classes concern the baseline, the file `.github/owner-baseline.json` that records which GitHub account id each owner login first resolved to. `unbaselined` marks a live owner not yet in that file, and `baseline_orphans` marks recorded owners whose entries have left the corpus. Of the six, only `identity_changed` makes the sweep fail.